# Design note: what fixed role names mean for an EFS bucket

In customer-owned storage for Enterprise Frontier Safeguards (EFS, in beta), IAM roles in your AWS account give Anthropic access to your Amazon S3 bucket. Their names follow one of two patterns: a prefix of `anthropic-efs-<RoleDigest>-`, or a fixed name such as `anthropic-efs-ingest`. The pattern has two consequences.

The first concerns capability. On Claude Platform, only a bucket whose roles carry the `anthropic-efs-<RoleDigest>-` prefix can take Transcripts and Safety Cases. With fixed names, the way forward is a new bucket, selected under both **Safety Case and Transcript storage** and **Sealed Safety Data storage**.

The second concerns acceptance. Suppose **Test setup** in the Claude Console reports "Anthropic could not assume the verify role", the bucket has never passed the test, and its roles have fixed names. That setup was built from an earlier setup file. Anthropic won't accept a new bucket with such roles, and editing the roles won't produce a pass. Recovery goes like this:

1. Delete the storage destination.
2. Run **Connect storage** again with a new bucket name, using the file or values from the dialog. Terraform users work in a new folder and don't apply in the earlier one.
3. If no other bucket depends on the earlier roles, you can remove them and then delete the unused bucket.

Role names also explain why the file should come from the dialog. A copy obtained anywhere else can produce roles with names that the test can't locate. The remedy is again to delete the storage destination and connect a new one, with a new bucket name and the dialog's own file.